**Odd labels in the name column**

An operations manager at a publishing house, Rashid, opens a spend export and finds "Deleted User", "Claude Security" and several blanks among his colleagues' names. None of these is a bug in the export.

The column is `actor.name` from the legacy Claude Enterprise report `GET /v1/organizations/analytics/user_cost_report`, which requires the `read:analytics` scope. The value is `"Deleted User"` when the account was deleted, or when the user is no longer a member and the organization has chosen to hide removed users' names. Otherwise a removed user's name stays populated, unless `email_address` is withheld, in which case the name is null too. The name is also null for someone who never set one. System-minted service accounts show the service name, such as `"Claude Security"`, or null.

Rashid tells these rows apart by `actor.user_id`. New integrations should use `GET /v1/organizations/analytics/cost`.